**Costing a setup the eval has not run**

Measured cost per request exists for the current Claude API setup once its baseline run finishes, but alternative mixes of model, effort and thinking have no such number yet. Each one gets around twenty requests covering the different task types. The results show whether the API takes the settings, how many tokens are used and how many seconds pass, and nothing else, quality included, is read from them. A measured latency search prices its non-baseline configurations from this check that the API accepts them.